**Conveniences you reimplement when the loop runs at Anthropic**

Keeping track of how many turns have passed, handling a typed command, and styling a reply all happen in your own program when the agent runs on Claude Managed Agents (beta). Text can be processed at two moments: ahead of an outgoing `user.message`, or following an incoming `agent.message`. Those moments cover what the Claude Agent SDK provided as slash commands and output styles. A client-side turn count replaces the SDK's `max_turns` option (`maxTurns` in TypeScript).